**Refactoring walkthrough: giving a PHP call to the Claude API a timeout and useful logs**

The starting point is a function that builds its client with `'timeout' => 5.0` in `requestOptions:` and logs nothing. That option has no effect alone, because the Claude API PHP SDK doesn't enforce it. The refactored version moves the limit to the Guzzle HTTP client and records rate-limit headers:

```php
use Anthropic\Client;
use Anthropic\Core\Exceptions\APIConnectionException;
use GuzzleHttp\Client as GuzzleClient;

$client = new Client(requestOptions: [
    'transporter' => new GuzzleClient(['timeout' => 5.0]),  // seconds
    'maxRetries' => 2,  // the default
]);

try {
    $response = $client->messages->raw->create([
        'model' => 'claude-opus-5-6',
        'maxTokens' => 1024,
        'messages' => [['role' => 'user', 'content' => 'Hello']],
    ]);
    error_log($response->getHeaderLine('anthropic-ratelimit-requests-remaining'));
    error_log($response->getHeaderLine('anthropic-ratelimit-tokens-reset'));
    $message = $response->parse();
} catch (APIConnectionException $e) {
    error_log('Claude API call did not complete');
}
```

**Change one: the timeout.** Five seconds is now enforced, but for each attempt. The SDK retries an attempt that times out, so one original attempt and two retries can use 15 seconds, with backoff on top. The general bound is the timeout multiplied by (`maxRetries` + 1), plus backoff.

**Change two: the catch block.** Once the retries are spent, a timed-out call throws `Anthropic\Core\Exceptions\APIConnectionException`.

**Change three: the headers.** Calling through `->raw` returns the HTTP response, whose `getHeaderLine()` reads the two rate-limit headers. `parse()` then produces the normal message, so downstream code stays as it was.

One follow-up remains. When a call fails with an error, `$response` is never assigned, and headers have to be read from the exception's `$e->response` instead.